An operations engineer runs a log-triage agent configured to drop old tool output as it works. He has been guessing whether that ever happens by comparing token counts between turns.

Guessing is unnecessary, because the Claude API reports it. When tool-result clearing fires (the feature that drops old, re-fetchable tool results), the response lists it in `response.context_management.applied_edits`. Each edit can carry `cleared_tool_uses`, the number of tool results cleared, and `cleared_input_tokens`, the number of tokens freed. The Python agent loop in the Claude Cookbook context engineering notebook reads these fields defensively:

```python
cm = getattr(response, "context_management", None)
if cm is not None and getattr(cm, "applied_edits", None):
    for edit in cm.applied_edits:
        cleared_uses = getattr(edit, "cleared_tool_uses", None)
        cleared_toks = getattr(edit, "cleared_input_tokens", None)
```

Using `getattr(..., None)` yields `None` when a field is absent. The loop stores both values with the turn number as a clearing event and prints a line for it.